# Prompt review: improving a renovation request to Claude

**Draft prompt, sent with several saved kitchen photos:**

> Here are kitchens I like. Create a spreadsheet.

**Comment 1: Ask for the style by name.** Claude can analyze inspiration images and pin down the aesthetic running through them, which helps with finding matching pieces and describing the vision to contractors. It can also search price ranges to show where to save and where to invest. The draft asks for neither.

**Comment 2: Define the research.** The kitchen prompt in Claude Academy lists countertops, cabinets, flooring, backsplash, and hardware, then says:

> Find 3-5 options per category at budget, mid-range, and premium levels with brands, pricing, quality ratings, and investment priorities.

**Comment 3: Describe the workbook.** That same prompt requests a style guide with hex codes, a material database, three packages whose formulas calculate automatically, and an ROI sheet.

**Comment 4: Say that design matters.** With only "Create a spreadsheet," Claude might fall back on basic formatting. It can deliver more polished work when prompted explicitly and given details like custom typography, specific palettes, color-coded priorities, clean section headers, and tight visual hierarchy. The Academy prompt asks for "premium typography (Garamond headers, Inter body)" and for the aesthetic's color palette to be built into the workbook.

**Comment 5: Plan the handoff.** After the workbook is done, a second prompt can have Claude merge the spreadsheet, images, and style guide into a single contractor brief. Ask for the style breakdown, material specs and sources, budget per category, must-haves versus flexible items, and key questions, so the bids that come back are accurate.